**Q: My understanding is that the frontend-design skill is fine with a single font family for both headings and body text. Have I got that right?**

Yes. The frontend-design skill in Anthropic's claude-plugins-official repository says a page can use one type family or two, and that two families must be clearly distinct. It regards typography as what carries the personality of the page, so it tells Claude to choose typefaces deliberately instead of reaching for the default families used on any other project.

It also asks for a clear type scale that follows the default guidance of The Elements of Typographic Style, with intentional weights, widths and spacing. When type serves as a headline or visual element, the treatment itself should be an active part of the design and not a neutral delivery vehicle for the content.